After a leadership workshop, the chief digital officer of a fashion retailer adds up her team's self-assessment scores and gets 39. Her question is whether to test AI in one department at a time or move on several fronts together.

The scores came from the readiness matrix in Anthropic's Enterprise AI Transformation Guide for Retail, which rates eight dimensions from 1 to 6 each. In its scoring guide, a total of 32-48 points means High Readiness, the top of three bands. A 39 falls inside it.

For retailers in this band, the guide recommends launching comprehensive transformation with parallel pilots across three areas: customer experience, merchandising and operations. Following that advice, she would run pilots in all three at the same time. The single controlled pilot is what the guide recommends for the lowest band, 8-15 points.